**Q: Our build machine runs Claude Code with nobody at the keyboard, so no one can click a trust prompt. How do I let the project's MCP header script run?**

Record the trust in `~/.claude.json`. Claude Code runs the `headersHelper` of a project `.mcp.json` or local-scope MCP server only in a trusted project directory, and you can grant that without a dialog by setting `projects["<path>"].hasTrustDialogAccepted` to `true`:

```json
{
  "projects": {
    "<path>": {
      "hasTrustDialogAccepted": true
    }
  }
}
```

Replace `<path>` with the folder Claude Code keys the trust on. A parent folder's trust doesn't count, and neither does the automatic trust that `claude -p` or SDK sessions get for hooks. The helper executes as an arbitrary shell command, so check what it does before you trust the folder.